**Our team builds on the Claude Console and I figured every organization endpoint works for us. Can we use the plugin marketplace lookup too?**

No. The Plugins API, which includes the Get Plugin Marketplace endpoint (`GET /v1/organizations/plugin_marketplaces/{marketplace_id}`), is offered to Claude Enterprise organizations only. Claude Platform organizations, the ones that use the Claude Console, cannot use it, even though the path sits under `/v1/organizations`.

There is a second exclusion to know about: organizations with HIPAA readiness enabled are also shut out of the Plugins API. To retrieve a marketplace by ID, you need a Claude Enterprise organization that does not have HIPAA readiness turned on.